Beta headers are how Claude Platform grants access to experimental features and new model capabilities before they become part of the standard API. One feature reached this way is async tools in Claude Managed Agents, which let an agent keep working and answer your messages while tool calls run. Async tools are in beta on select models, and the header they need is `managed-agents-2026-04-01`.